**What editing can VideoDB do in Claude, and how do I get the finished video?**

The VideoDB connector for Claude handles three kinds of edits. It trims footage. It adds text, images or existing audio tracks to a video. It also reframes footage for Shorts and Reels. On the audio side, the capability as listed is adding tracks that already exist. Once the edit is done, you have two ways to receive it: you can stream the result, or you can request an MP4 export if you want a file.